To fill a spreadsheet of library book summaries, a developer plans to parse what comes back from `ant messages create`, a command of the `ant` CLI for the Claude API. The parser needs to know the shape of the response before any code gets written, and printing one sample result only shows the fields that happened to appear once.

The Claude API reference is the place to look. It documents every API resource that the `ant` CLI exposes, and it describes endpoint-specific parameters, request fields, and response schemas. The Messages entry for the CLI is at https://platform.claude.com/docs/en/api/cli/messages/create.

The terminal help covers a narrower need: `ant --help` gives a local list of resources, and `--help` after a subcommand gives its flags and parameters. For the response schema that the parser depends on, the developer reads the API reference.